A freelance developer, Noor, inherited a client's Claude Agent SDK project that connects to an unfamiliar inventory server. She needs to write an approval list and has been guessing names like `get_stock`, rerunning the agent after each guess.

There are three direct ways to learn which tools an MCP (Model Context Protocol) server provides. She can check the server's own documentation. She can ask Claude to list the tools available from the server. Or she can inspect the `tools` array in the `system` init message, where every MCP tool name starts with `mcp__`.

The init message shows full names in the `mcp__<server-name>__<tool-name>` form that `allowedTools` expects. It includes tools only from servers that have connected by then or that have a cached tool list, so an unconnected inventory server without a cache won't appear there.